The warning `does not load (...), so Claude Code ignores the whole file` names a settings file and puts that file's error in parentheses, for example `its "permissions" is not valid`. To resolve it, correct that error in the file. Next, check whether the change made by the plugin command, such as `claude plugin install` or `claude plugin enable`, is still in the file, and run the command again if it isn't. One exception applies: if a newer Claude Code wrote the file, update Claude Code instead.